**Is there a cap on how many comments Claude handles from other editors?**

*We ran a big review on a shared Claude Code artifact, and partway through Claude seemed to stop noticing what the other editors were sending it.*

You probably hit the hourly limit. An artifact is the live page Claude Code publishes to claude.ai, and the session that published it watches for comments on v2.1.228 or later. Once other editors have produced 60 comments or thread activations on one artifact within an hour, Claude skips their new comments on that artifact. Activating a thread means sending a comment with **Send to Claude** selected or mentioning `@claude`.

The skipping lasts until that hour's comments age out.